**For a GitHub coding agent on Claude Managed Agents, how would I keep the built-in tools but shut off web access tools, alongside the GitHub MCP tools?**

List the built-in toolset, `agent_toolset_20260401`, next to the GitHub `mcp_toolset`. This TypeScript agent on `claude-opus-5-6` does so:

```ts
const agent = await client.beta.agents.create({
  name: 'GitHub Agent',
  model: 'claude-opus-5-6',
  mcp_servers: [
    { type: 'url', name: 'github', url: 'https://api.githubcopilot.com/mcp/' },
  ],
  tools: [
    {
      type: 'agent_toolset_20260401',
      default_config: { enabled: true, permission_policy: { type: 'auto' } },
      configs: [
        { name: 'web_fetch', enabled: false },
        { name: 'web_search', enabled: false },
      ],
    },
    { type: 'mcp_toolset', mcp_server_name: 'github' },
  ],
});
```

`default_config` enables the toolset by default and sets the `auto` permission policy. The `configs` array then names individual tools, turning off `web_fetch` and `web_search`. The last entry brings in the tools of the MCP server named `github`.